# Questions and Answers: Structure and Integrations of the Deployment-Orchestrator Example

**Where does this agent come from?**
It is the file `agents/orchestration/deployment-orchestrator.md` inside `enterprise-devops`, the advanced example plugin. That example ships with the plugin-structure skill of the plugin-dev plugin in Anthropic's claude-plugins-official repository. The agent specializes in orchestrating complex deployments across multiple environments.

**What goes in its frontmatter?**
The YAML block at the top of the file has two fields. One is a `capabilities` list. The other is a `description`, which reads "Orchestrates complex multi-environment deployments with rollback capabilities and health monitoring".

**Where are its integrations written down?**
They appear in the Markdown body that follows the frontmatter, alongside the agent's expertise and its orchestration process.

**Which MCP server handles which task?**
The agent uses three. Provisioning infrastructure goes to `terraform`. Triggering deployment pipelines goes to `github-actions`. Deploying and managing containers goes to `kubernetes`.

**Does monitoring also go through one of those servers?**
The Monitoring Integration part of the file takes another route and integrates with monitoring tools via the plugin's shared `lib/` code. The snippet pulls `DatadogClient` from the Datadog integration module and awaits `getMetrics` for a service and a time range:

```javascript
const { DatadogClient } = require('${CLAUDE_PLUGIN_ROOT}/lib/integrations/datadog')
const metrics = await DatadogClient.getMetrics(service, timeRange)
```

**What is `${CLAUDE_PLUGIN_ROOT}` doing in that path?**
It is the variable that Claude Code plugins use for portable path references. The example shows that an agent file can point at the plugin's own `lib/` modules by starting the `require` path with it.